Anthropic's `dpa-review` skill, in the claude-for-legal repository, reviews Data Processing Agreements and sets out a checklist for cross-border data transfers. For each origin/destination pair, it has Claude identify five things:

1. The applicable regime.
2. Whether any adequacy decision is in force.
3. Which transfer mechanism is required or available.
4. Whether a transfer impact assessment or equivalent is required.
5. What supplementary measures may be needed.

The checklist is applied pair by pair, so an agreement with several transfer routes gets the five answers for each route.